`builtinBrowserDefaultDomainPolicy` set to `block` became less restrictive in Claude Desktop v20.3155.1 (2026-12-24) for third-party (3P) deployments. An allowed page in the built-in browser could then load scripts and images from other sites and send them data. To limit that, administrators list the hosts they allow, together with their allowed sites, in `allowedEgressHosts`. The side effect is that Claude's commands can reach those hosts too.